After splitting her publishing workflow among three helper agents, an editor at a trade magazine wrote a careful prompt for the coordinating agent and one quick sentence for each helper. The helpers' output was vague. Anthropic's January 23, 2026 article "Building multi-agent systems: When and how to use them" points at the likely gap: each specialized agent is only as good as its instructions.

In the orchestrator-subagent pattern, a lead agent spawns and manages subagents for specific subtasks, and each specialized subagent has its own system prompt. According to Anthropic, the prompt engineering best practices that improve a single agent's outputs apply to every one of those system prompts. The editor's fix is to give each helper's prompt the same attention she gave the coordinator's, and to expect that maintaining several specialized agents increases prompt maintenance overhead.